The `ant` CLI from Anthropic owns the control plane in the recommended setup for Claude Managed Agents. Control plane here means creating and updating agents and environments, which are defined in version-controlled files and synced with `ant apply`. Application code owns the other half, the data plane: it creates sessions with the stored agent ID, which in the Anthropic Java SDK is done through the beta call `client.beta().sessions().create`.